Last quarter, Olu's team gave several codebases new names, but the configuration file he uses to set up Claude for Slack still has the old ones. His update is rejected, and he would prefer not to look up each new name by hand.

The error response supplies them. In the beta Claude Tag organization API, the code `repository_renamed` (HTTP 400) means an added entry is a former name of a repository that is available to the organization. Its `details` is a `BetaRepositoryRenamedErrorDetails` object:

```
current_names: map[string]
error_code: "repository_renamed"
```

`current_names` maps each such entry, as sent, to the repository's current entry. The keys are the outdated strings from Olu's request and the values are what those repositories go by now, so he can replace each key in his file with its mapped value.